**Unstored turns in a message thread**

A message thread (beta, Claude Messages API) does not report whether a turn was saved on the server; no response carries that information. Some turns aren't stored, such as one written by a fallback model or one that ends in a tool call cut off by `max_tokens`. The gap shows up later, when the continue request returns `thread_not_found`. For that reason the application keeps every message, Claude's replies included, and has a replay path, a new create request with the full conversation, from the start.